# Troubleshooting: folders are missing after Claude Desktop migrated to Claude Enterprise

**Symptom.** After Claude Desktop moved from a cloud provider to Claude Enterprise, a user's sessions have no folders, a project points to a new, empty folder under `Projects` in the Claude files folder, or a scheduled task or Code session still has its folder but can't work in it.

**Likely cause.** This is how the migration treats folders outside the `allowedWorkspaceFolders` list. Projects already directly inside `Projects` keep their folder, and folderless projects get one there.

**Confirm it.** In the migration's status file, `gaps` lists `sessions`, `projects`, or both. `main.log` holds a warning containing `left one or more folders unconnected`, which counts the folders but doesn't name them. Migrations run on releases before Claude Desktop 7.37095.0 wrote neither, so an empty `gaps` from one of them doesn't prove that every folder arrived.

**Check these causes:**

- The list omits the Claude files folder (`~/Claude` by default, `~/Documents/Claude` on older installs), so sessions open without the project folders inside it. In the cloud provider setup, **Settings > Desktop app** shows it under **Storage folder**.
- The list's single entry uses a variable such as `%OneDriveCommercial%` that wasn't set when Claude started. Claude then allows no folder at all.
- A list under **Allow workspace folders** in **Organization settings > Capabilities** can limit the migration the same way. If you are keeping the key out, don't choose **Allow only the folders on the list** or turn that setting off until all users have finished migrating.

**Fix.** The files are still where they were. Changing or removing the list now won't reconnect them, so the user has to attach the folders again. For computers that haven't migrated, make the list cover users' work folders, but don't list a home folder.